Copying a display title such as `Sales Data (EU)` into a request as the label of a remote MCP server invites trouble on Claude Opus 5.6 and Claude Sonnet 5.6, where it can cause a 400. The spaces and parentheses fall outside the safe set for the Claude API's beta MCP connector. A short rewrite limited to ASCII letters, digits, hyphens and underscores, such as `sales_data_eu`, is the kind of value to put in the `name` field of an `mcp_servers` entry.